`list_users` is an example tool in SEP-2106, a Model Context Protocol (MCP) proposal created 2026-01-06 and now Final. It demonstrates how a tool declares an array as its output. The `inputSchema` (the schema for arguments) stays `"type": "object"`, while the `outputSchema` (the schema for the structured result) is `"type": "array"`.

```json
{
  "name": "list_users",
  "description": "List all users in the system",
  "inputSchema": {
    "type": "object",
    "properties": {
      "limit": { "type": "integer", "minimum": 1, "maximum": 100 }
    }
  },
  "outputSchema": {
    "type": "array",
    "items": {
      "type": "object",
      "properties": {
        "id": { "type": "string" },
        "name": { "type": "string" },
        "email": { "type": "string", "format": "email" }
      },
      "required": ["id", "name"]
    }
  }
}
```

Servers returning such arrays MUST also emit the serialized JSON in a `TextContent` block for older clients.